`onConnect` is a Zoom Apps SDK event that fires when the other instance of a Zoom App connects. A Zoom App can run a main client instance and a meeting instance at once, and either one registers a handler for the event through `zoomSdk.addEventListener`. The Zoom plugin's zoom-apps-sdk skill, in Anthropic's knowledge-work-plugins repository, shows this listener:

```javascript
zoomSdk.addEventListener('onConnect', (event) => {
  console.log('Other instance connected');
});
```